**Could you give me a cheat sheet for the `status` field in the `mcp-proxy` log of a Claude Enterprise MCP tunnel? I never know which numbers to worry about.**

In a `request completed` line, `status` is your MCP server's response. Find the line with the connector's hostname in `request_host`, then read it this way:

- `200` or `202` at the time of the request means that the tunnel works.
- `401` before sign-in is normal.
- `404` can mean a wrong path in the connector URL.

If the test call has a status other than `200`, `202`, or a pre-sign-in `401`, or has no line at all, trace where the request failed: connection first, then TLS handshake, then routing. For research preview tunnels, this guidance holds on release 3.0.0 or later.